Waiting briefly can resolve both common surprises around a first request to Claude Models on Google Cloud (Anthropic managed). Role grants and services that were just added may need a moment before they apply, and the Claude Console's Usage page may stay blank for a few minutes after the call. A permission error also deserves two concrete checks on the project being called: whether the caller holds `roles/claude.user` or `roles/claude.admin` there, and whether the project has enabled `claude.googleapis.com`.